**`xhigh` and `high` for Claude Sonnet 5 coding products**

`xhigh` and `high` are levels of the effort parameter, which trades Claude's intelligence against token spend. They are the two levels advised for coding products built on Claude Sonnet 5, as one part of maximizing both performance and token efficiency. On this model `high` is the default, and `xhigh` is the setting recommended for the hardest coding and agentic use cases.